**Where to find reference code for MCP client credentials**

A developer adding machine-to-machine authentication to a Model Context Protocol (MCP) client or server may want implementations to read and compare against. For the OAuth Client Credentials extension, which lets automated systems such as CI/CD pipelines and background services connect to MCP servers without a user approving access, the reference implementations and source code are published on GitHub. They live under the `modelcontextprotocol` account in the repository named `ext-auth` (https://github.com/modelcontextprotocol/ext-auth).